**Failed retrievals are skipped, not scored as zero, in the Claude Cookbook RAG evaluation**

If retrieval throws an exception on one question during the retrieval evaluation in the Claude Cookbook guide on retrieval augmented generation (RAG), that question does not pull the averages down. An error message is logged and the question is skipped, so the averages cover only the questions that were retrieved without error, and the per-query lists can be shorter than the dataset. This behavior belongs to the Python function `evaluate_retrieval`, which hands back the averages and F1 followed by the per-query precision, recall and Mean Reciprocal Rank lists, in this order:

```python
return avg_precision, avg_recall, avg_mrr, f1, precisions, recalls, mrrs
```